**My MCP App renders, but how does it get the output of the tool call that opened it in the first place?**

The host (the application displaying your UI) pushes that result to the app, and you receive it through `app.ontoolresult`. This is a callback on the `App` instance from `@modelcontextprotocol/ext-apps`. It fires when the host pushes a tool result to your app, for example when the tool is first called and the UI renders. In TypeScript, a typical handler finds the text item in the result's `content` array and writes it to the page:

```typescript
const serverTimeEl = document.getElementById("server-time")!;

app.ontoolresult = (result) => {
  const time = result.content?.find((c) => c.type === "text")?.text;
  serverTimeEl.textContent = time ?? "[ERROR]";
};
```

When the result has no text content, `time` is undefined and the element shows `[ERROR]`.